A live-auction site shows bidders a written summary of each lot as it comes up, generated by Claude Opus 5.5. The team likes the summaries, but text arrives slower than the auctioneer moves, and they have started cutting the summaries short to keep up.

Fast mode is the Claude Platform option aimed at this. It provides faster output from Claude Opus 5.5 (`claude-opus-5-5`) at premium pricing, so the team keeps the model they already use and pays more for speed.

The budget question follows directly. Standard Opus 5.5 rates are $4 per million input tokens and $20 per million output tokens, and fast mode carries a premium, so the team should check its rate before estimating costs. A reasonable plan reserves fast mode for the live summaries and leaves catalogue text prepared in advance on standard pricing.